Retries aren't helping a concert-venue scheduling bot. Its developer wrapped the Claude calls in a backoff loop, but requests to the newly chosen model fail each time, while the previous model still answers from the same workspace.

The workspace is on Legacy ZDR (Zero Data Retention), the new model requires data retention, and Anthropic hasn't authorized the organization to use it under Legacy ZDR. Requests fail in that situation, so the fix is to send them from a different workspace. Claude Platform offers two destinations. A workspace that uses Enterprise Frontier Safeguards (EFS), a beta for eligible organizations, keeps ZDR: Anthropic doesn't retain the Messages API prompts and responses. A workspace on Anthropic-managed storage also works, with the difference that Anthropic stores encrypted copies of the prompts and responses there. The bot selects the workspace by API key or workspace ID.